**Delegating market research for a competitive analysis**

Gathering market evidence about competitors can be handed to a dedicated subagent. In Anthropic's example, the subagent is told to locate authoritative sources such as Gartner, Forrester and industry reports, collect numbers on market share, growth rates and funding, and weigh analyst opinions and customer reviews. It then synthesizes trends and patterns and reports them with citations and confidence levels. Its tool line is short:

```
tools: Read, Grep, Web-search
```

The description asks for it to be used proactively. This is the `market-researcher` subagent from the research agent walkthrough in the "Skills explained" guide, dated March 5, 2026.